**Reporting a custom tool's success or failure**

After client code finishes a custom tool call for Claude Managed Agents, the agent needs to learn what happened. Normal output goes back as a text block with the error flag off, and a Python client can write "(no output)" when the tool gave back nothing. An exception goes back as a description of the failure with `"is_error": True`, worded for the agent, since it reads the message. Both cases use one event type, `user.custom_tool_result`, shown here for a success:

```python
{"type": "user.custom_tool_result", "custom_tool_use_id": call.id,
 "content": [{"type": "text", "text": text}], "is_error": False}
```